**What details do I actually see for each certificate, such as expiry or fingerprint, when I list them for an MCP tunnel?**

Both appear in the example response of List Tunnel Certificates, the Admin API beta endpoint `GET /v1/organizations/tunnels/{tunnel_id}/certificates`. A certificate in its `data` array looks like this:

```json
{
  "id": "tcrt_01JmWq4ZxnBvR7tKpY2sLdH9",
  "archived_at": "2024-11-01T23:59:27.427722Z",
  "created_at": "2024-10-30T23:58:27.427722Z",
  "expires_at": "2024-10-30T23:58:27.427722Z",
  "fingerprint": "9f86d081884c7d659a2feaa0c55ad015a3bf4f1b2b0b822cd15d6c15b0f00a08",
  "tunnel_id": "tnl_01Hx9Kp2RtQvMn3sWbYdLcF8",
  "type": "tunnel_certificate"
}
```

The example has seven fields: `id`, the timestamps `archived_at`, `created_at` and `expires_at`, the `fingerprint`, the `tunnel_id`, and `type` with the value `"tunnel_certificate"`. This endpoint is deprecated and will be removed after a migration window; new integrations should use `/v1/tunnels` on the Claude API.